Eval scores that depend on the order in which tasks ran, agents that read hints left behind by a previous run, and side effects of one task that alter another task's score can all come from state shared between trials. The remedy is to start each trial fresh, with leftover files, database rows, git history, environment variables and cached results from prior trials or tasks all gone. Anthropic's eval-audit-and-sweep skill includes this in its Phase 1 audit checklist, `references/audit.md`, under the name "Clean, isolated state per trial", and has Claude verify it in the setup and teardown code.